**Keeping agent files on Google Cloud**

Teams that run self-hosted Claude Managed Agents on Kubernetes and want file contents in Google Cloud need one role and one setting. The role is Storage Object User, assigned to the server's workload identity on the bucket. The setting is the value of `store` in the server values file, which enables the Files API (in preview) with Google Cloud Storage through the `gcs` backend:

```yaml
store: {backend: gcs, gcs: {bucket: <bucket>}}
```